Two, six and six are the numbers of cells, or configurations, that the three models get in the Picking the Right Model workshop's tau2-bench sweep. `claude-sonnet-4-6` and `claude-opus-4-7` each run with thinking off or `{"type":"adaptive"}`, crossed with `low`, `medium` and `high` effort. `claude-haiku-4-5` has no effort axis and rejects `adaptive`, which leaves thinking off and thinking on as `{"type":"enabled","budget_tokens":4096}`. These per-model constraints are stated in, and encoded by, the tau2-bench reference of Anthropic's eval-audit-and-sweep skill.